# When a deferred tool call doesn't follow the simple path

Claude Code's `PreToolUse` hook can return `"defer"` so that a program running `claude -p` as a subprocess can pause Claude at a tool call, gather input in its own interface, and resume. In the main conversation of an interactive terminal session, `"defer"` sends the call through the normal permission flow instead. In the simple case, one call is deferred, the result has `stop_reason: "tool_deferred"`, and `deferred_tool_use` describes the call. Three situations depart from that case.

The first arises when Claude makes several tool calls in a single response and the hook defers more than one. No more than one call remains pending, and it is the first that the hook deferred. That call appears in `deferred_tool_use`. Every other deferred call is refused, and Claude is told to issue it again, at which point the hook runs on the repeat. Versions before v2.1.349 kept one deferred call and didn't run the others.

The second arises when Claude Code retries a response without streaming. Here nothing stays pending: each call the hook deferred is refused, and Claude is told to make each one again. Before v2.1.349, such calls went through the normal permission flow.

The third shows up at resume time. If the pending call's tool is absent from the resumed session, perhaps because its MCP server isn't connected, the result reports `stop_reason: "tool_deferred_unavailable"`. The hook isn't invoked, and `deferred_tool_use` names the missing tool.

An integration therefore handles at most one pending call from a response, expects its hook to see repeated calls, and checks `stop_reason` for both `tool_deferred` and `tool_deferred_unavailable`.